Priya looks after the tools at a mid-sized design firm. The firm owns a Plugin, and she wants a script that can show who it is meant for, change that, and undo a change later.

The Claude API's beta Plugin Installation Settings endpoints cover all three jobs. An installation setting says which members an organization-owned Plugin is for. The endpoints sit under one base path:

```
/v1/organizations/plugins/{plugin_id}/installation_settings
```

A `GET` on that path lists the Plugin's installation settings. A `POST` to the same path with `/{target}` added sets or changes a setting, and a `DELETE` to that longer path removes one. Setting and removing each apply to the whole organization or to one RBAC Group. Priya's script fills in `{plugin_id}` for the firm's Plugin and picks the method that matches the job.